# Decision guide: settings that shape a `/chronology` run

The chronology skill belongs to the litigation-legal plugin in Anthropic's GitHub repository anthropics/claude-for-legal. It creates or refreshes a litigation timeline from declared sources and uploads by extracting dated events, de-duplicating them and rating their significance under the matter theory. Use it when the task is a timeline from a production or a matter file, including a request as brief as "what happened when." Three decisions determine what comes back.

**Which mode will run?** Look at `## Role` in the plugin's CLAUDE.md.
- In-house litigation counsel default to `--matter`.
- Firm associates and paralegals default to `--documents`.
- A `solo` or `other` role defaults to `--matter`, and both modes are mentioned on the first run so that you can pick.
- To depart from the default for one run, pass the mode flag.

Either way you receive a timeline, 🔴/🟡/⚪ tags, gaps and a statement-of-facts variant. Only the source profile and the significance frame differ.

**Whose perspective governs the tags?** Look at `## Side` in the practice profile.
- If it names a side, that framing applies unless the matter's own posture overrides it.
- If it says "both" or "varies," expect to be asked for each chronology. The events stay the same, because the timeline is side-neutral.
- For a Statement of Facts, the side default holds unless you say otherwise.

The output opens with a line in the form `Significance tags applied from [plaintiff / defense] perspective.`

**Where will the documents come from?** The order is fixed: paths you supply in the session, then the default matter folder, then the sources declared in CLAUDE.md. A source that cannot be reached is noted under Gaps. An event found in several readable sources becomes one entry that lists all of them.